Three programmers maintain a chess-tournament pairing tool, and each pastes a slightly different "act as a careful reviewer" paragraph at the top of their messages to the agent. They want the role written down once. Claude Managed Agents has the `system` field for this: it describes the agent's role and behavior and is a top-level field of the request that creates the agent. A session can override it for that session only, through the `agent_with_overrides` form of `agent`. This cURL call defines a reviewer on `claude-opus-5-6` with web tools off; under its `auto` policy a tool call can pause for approval.

```bash
curl -X POST https://api.anthropic.com/v1/agents \
  -H "Content-Type: application/json" \
  -H "x-api-key: $ANTHROPIC_API_KEY" \
  -H "anthropic-version: 2026-10-21" \
  -H "anthropic-beta: managed-agents-2026-04-01" \
  -d '{
    "name": "Code Reviewer",
    "model": "claude-opus-5-6",
    "system": "You are a senior code reviewer. Be thorough and constructive.",
    "tools": [{
      "type": "agent_toolset_20260401",
      "default_config": { "permission_policy": { "type": "auto" } },
      "configs": [
        { "name": "web_fetch", "enabled": false },
        { "name": "web_search", "enabled": false }
      ]
    }]
  }'
```